**Q: I'm post-processing the tunnel list from the Anthropic Terraform provider. My understanding is that a null `archived_at` just means the tunnel hasn't been archived. Have I got that right, and what format are the timestamps in?**

You have it right: in the `anthropic_beta_tunnels` data source, `archived_at` is null if the tunnel is not archived.

Both timestamps on an entry in `items` are read-only String attributes holding RFC 3339 datetime strings. `created_at` indicates when the tunnel was created, and `archived_at` indicates when it was archived. Keep in mind that the `include_archived` argument defaults to false, so archived tunnels are left out of the results unless you set it to true. The provider (`anthropics/anthropic`) is in public beta.